**Starting Claude's reply for it (Claude 3 era)**

In 2024, a developer at a recipe site generated ingredient lists with a Claude 3 model through the Claude API. She wanted every reply to begin with the same opening text, and she had been trimming and patching the start of each reply in her own code.

Pre-filling addressed this. To pre-fill a response is to supply its first part yourself. According to the evaluation in the Claude Cookbook's Retrieval Augmented Generation guide (July 2, 2024, written for Claude 3-era models), Claude's response could be pre-filled by supplying the `content` parameter in a message with the assistant role.

She would therefore have included an assistant-role message in the request's messages and placed her opening text in its `content` parameter. This account dates from July 2024 and covers Claude 3-era models.